`"jwks": {"type": "discovery"}` is the setting for a Kubernetes federation issuer on Claude Platform whose issuer is publicly reachable, and it takes the place of pasted `inline` keys. Workload Identity Federation (WIF) requires Anthropic to validate token signatures. With no inline keys registered, the issuer's JWKS endpoint (where its keys are published) must be reachable from the public internet over HTTPS on port 443.

```json
"jwks": { "type": "discovery" }
```